Two administrators at a university research lab disagree. One remembers switching on the list of approved GitHub accounts for their Claude organization last month, and the other believes that it was switched off again later. Neither took notes.

The Claude Compliance API settles it. Its feed records a `github_app_link_allowlist_updated` activity (object `GitHubAppLinkAllowlistUpdated`) when the organization's allowlist of GitHub accounts for the Claude GitHub App is turned on or off, and also when the accounts on it change.

```
GET /v1/compliance/activities?activity_types[]=github_app_link_allowlist_updated
```

Each activity has a required boolean, `enabled`, which says whether the allowlist is on after the update. An entry with `enabled: true` may be a change of accounts and not a switch-on, so the administrators read the entries in `created_at` order and look for where the value flips.